The partner-built Zoom plugin's common-fixes table (anthropics/knowledge-work-plugins) includes rows for 429 and 400 responses from the Zoom REST API. A 429 rate limit error calls for checking the request rate and implementing throttling. A 400 validation error calls for examining the request body and checking its field formats against the docs.